`user_profile_id` has no role in signing in with Claude (beta), and neither do `connection_type` and `connection_auth_target`. All three are authorization request parameters that a sign-in request should omit. This applies equally when the parameters are sent in the query string of a standard request and when they are sent in the body of a pushed authorization request.